`runner.params[:messages]` holds the conversation history in the Ruby SDK's tool runner, a beta helper that runs the tools Claude calls and loops over Claude API requests. Assigning a new value to it takes over message history only when the assignment happens inside an `each_message` or `each_streaming` block. A `feed_messages` call inside one of those blocks has the same effect. After a takeover, the runner does not append that turn's assistant message or tool results, so the Ruby code must add them itself if the turn is meant to count.